Delete Session Resource is an endpoint in the beta part of the Claude API. Its method and path are:

```
DELETE /v1/sessions/{session_id}/resources/{resource_id}
```

A call removes one resource from a Managed Agents session. The path names the session first and then the resource within it, so each request targets exactly one resource. Because the endpoint is in beta, example requests carry the header `anthropic-beta: managed-agents-2026-04-01`.